**Q: I'm setting up my first custom connector in Claude and there's a dropdown of header names. What's in it, and what if my server uses a name that isn't there?**

The **Request headers** list in the **Add custom connector** dialog offers standard authentication and routing names, including `authorization`, `x-api-key`, and `x-auth-token`. Every connector can use those. When your MCP server expects something else, choose **Custom header** and type the name yourself. A custom name works only if Anthropic has approved it; otherwise Claude rejects the save with an error. One restriction applies when the connector signs in with OAuth: you can't configure `Authorization` as a request header there, because OAuth uses that header.